A plant controller has just had production, downtime and order records from several systems merged into one dataset. She wants to know whether odd rows were quietly cleaned up before she saw the totals.

In Anthropic's Claude for Manufacturing plugin, the data-consolidate skill says none are fixed silently. Its integrity checks run in code, on every row, after the join. When a row fails a check, the failure is written as a named value in that row's `integrity_flags` field. These flags are separate from the skill's mismatch classes: no integrity flag is a mismatch class. Each flag is counted in the report's figures block and reported with example rows, so the controller can inspect real cases herself.

She should also expect overlap. A single row can carry more than one flag, so one record may appear under several counts.